**Q: Our Zoom Contact Center app keeps the agent's draft in a single global variable. I assumed each app instance only ever handles one engagement, so that should be fine, shouldn't it?**

That assumption doesn't hold. A single app instance can receive multiple engagement contexts, according to the Contact Center runbook in the partner-built Zoom plugin from Anthropic's knowledge-work-plugins repository.

The runbook's advice is to persist draft and workflow state by `engagementId`, so that each engagement has its own stored state. It warns specifically against assuming only one active engagement in chat, SMS and email workflows. Replace the global variable with storage keyed by `engagementId`.